`anthropic.advisor` is the agent name under which an advisor consultation, the working model's mid-turn request for guidance from a more capable model, shows up on the primary event stream of a Claude Managed Agents session (beta header `managed-agents-2026-04-01`). The consultation is not an `agent.tool_use` event. It is a thread lifecycle of five events in this order, and the third carries the advice in `content`:

```
session.thread_created
session.thread_status_running
agent.thread_message_received
session.thread_status_idle
session.thread_status_terminated
```